To test its plugin collection, a dairy cooperative's script copies the address from the local Git settings. On one laptop that address has a token embedded, on another it points to a self-hosted mirror, and both attempts return `400`.

The `validate_repository` endpoint of the Claude Enterprise Plugins API wants a `repository_url` of the form `https://github.com/{owner}/{repo}`, optionally ending in `.git`. It answers `400` if the URL is missing, exceeds 2,048 characters, carries credentials, names another host, continues into a longer path such as `/tree/main`, or uses a port other than 443 or 80. The body must be a JSON object, and `ref` is the only other field allowed. With the Python SDK:

```python
client = anthropic.Anthropic()

report = client.organization.plugin_marketplaces.validate_repository(
    repository_url="https://github.com/example-org/claude-plugins.git",
    ref="main",
)
```

For the mirror on another host, `validate_archive` takes a `.zip` of the marketplace directory.